A hotel chain's concierge bot, written with the Claude API TypeScript SDK, opens each request with a long guide to amenities. A developer adds the guest's room number to the very first line. The guide below it is untouched, yet the stored copy of the prompt stops being reused from one guest to the next.

The cause is how Claude API prompt caching matches requests. It is a prefix match: the prefix is the leading part of the request, and any byte change anywhere in it invalidates everything after that point. Being nearly identical does not count. One different digit in line one throws away the cached guide that follows.

Moving the room number into the user message, after the marked guide, keeps the prefix identical. Here `AMENITIES_GUIDE` is the fixed guide text:

```typescript
system: [
  { type: "text", text: AMENITIES_GUIDE, cache_control: { type: "ephemeral" } },
],
messages: [{ role: "user", content: "Room 412: when does the pool close?" }],
```